A developer wants to jump to the next batch of Claude audit events and tries building the paging value from the last event's identifier. The Claude for Government Compliance API does not work that way. Each response envelope includes `first_id` and `last_id`, which are opaque cursors, meaning position markers whose contents the client should not interpret:

```json
"has_more": true,
"first_id": "<opaque cursor>",
"last_id": "<opaque cursor>"
```

The developer must pass them back exactly as received and never construct them. Sending `last_id` as `after_id` continues from where the previous page left off, and sending `first_id` as `before_id` pages in the other direction. The two parameters cannot be combined in one request, and every page should carry the same `order` value.